`CreateProjectSchema`, a Zod schema in the Canopy build plan from Anthropic's archived `riv2025-long-horizon-coding-agent-demo` repository, describes a new project in the JIRA-like Canopy app. It requires a `name` of 1 to 100 characters and a `key` of 2 to 10 uppercase letters; `color` is optional but must be a six-digit hex code. `ProjectSchema` extends it with a UUID `id`, `issueCounter` (default 0), `isArchived` (default false) and `settings` (default `{}`).

```typescript
export const CreateProjectSchema = z.object({
  name: z.string().min(1).max(100),
  key: z.string().min(2).max(10).regex(/^[A-Z]+$/, 'Must be uppercase letters'),
  description: z.string().optional(),
  leadUserId: z.string().uuid().optional(),
  defaultAssigneeId: z.string().uuid().optional(),
  color: z.string().regex(/^#[0-9A-Fa-f]{6}$/).optional(),
  icon: z.string().optional(),
});
```